Enabling Resumable Messages (beta) does not guarantee a token for every long-running turn. One gap appears when a request runs past half an hour while the server timeout is still at its 60-minute default: the request can end before the timeout is reached, and no resumption token comes back for continuing the turn. This behavior belongs to Claude Models on Google Cloud (Anthropic managed), where requests can end after 30 minutes. Developers on that platform work around it by lowering `server_timeout_minutes` into the 15 to 29 range.